**Instrumenting a Python loop to log the first advisor call**

One number should be in hand before you remind an executor to use the advisor tool: the turn of its first unprompted call. The advisor tool is a Messages API beta through which the executor model consults a stronger advisor model. A reminder message (a nudge) tends to take effect at once. In Anthropic's turn-2 tests, 74 percent of nudged attempts on Sonnet executors called the advisor immediately, so a nudge can force a consult earlier than the executor would have chosen.

This loop records the turn and sends no reminder. It assumes that `client`, `messages`, a `tools` list containing the `advisor_20260301` tool and your `run_your_tools` dispatcher already exist.

```python
MAX_TURNS = 10
first_call_turn = None

for turn in range(1, MAX_TURNS + 1):
    response = client.beta.messages.create(
        model="claude-sonnet-5",
        max_tokens=4096,
        betas=["advisor-tool-2026-03-01"],
        tools=tools,
        messages=messages,
    )
    messages.append({"role": "assistant", "content": response.content})
    if first_call_turn is None and any(
        block.type == "server_tool_use" and block.name == "advisor"
        for block in response.content
    ):
        first_call_turn = turn
    if response.stop_reason == "pause_turn":
        continue
    if response.stop_reason != "tool_use":
        break
    results = run_your_tools(response.content)
    if results:
        messages.append({"role": "user", "content": results})
```

Detection depends on block type. Advisor calls arrive as `server_tool_use` blocks named `advisor`, whereas calls to your tools arrive as `tool_use` blocks, and only the latter get a `tool_result` from you. A check for `tool_use` would never see the advisor.

Two stop reasons continue the run. With `pause_turn`, the appended content is re-sent so that the API can finish the pending server tool. With `tool_use`, your client tools execute. Any other value ends the loop, whether it is `end_turn` or a `max_tokens` cutoff that needs separate handling, and `MAX_TURNS` caps the run at 10.